**Q: I'm writing error handling for the call that lists connector requests. Does it have its own error codes, and where in the response do I read them?**

List Connector Requests (`GET /v1/organizations/connector_requests`) has one code of its own, `too_many_connector_requests`, which comes with HTTP status 400. You find it in the response body as the value of `error.details.error_code`.

Read that field rather than relying on the status alone, because this endpoint also returns a 400 when `organization_id` is neither a UUID nor an `org_`-prefixed ID. Like any method of the Claude API, it can return the general HTTP errors too, so your handler needs a path for those. The endpoint is part of the Connectors API, in beta for Claude Enterprise organizations only.